**Can I write the error text Claude reads when my tool fails?**

*Hi! I'm fairly new to the Claude Agent SDK. My custom tool's exceptions are pretty cryptic, and I'd love to tell Claude something more useful, like what to try next. Is there a proper way to do that?*

There is. Catch the error inside your handler and return a normal result with an error flag set: `isError: true` in TypeScript, or `"is_error": True` in Python. Claude then reads whatever message you put in the content, which can say which request failed or suggest an alternative.

```python
return {
    "content": [{"type": "text", "text": "Request to the orders endpoint failed. Try a different order ID."}],
    "is_error": True,
}
```

Include the flag along with the text. It tells Claude the call failed, so the message isn't taken for odd-looking data.